After a merger, Amara's company keeps code on both GitHub and GitLab. She set up the first for Claude by way of an app, and she has spent twenty minutes searching GitLab for a matching Claude app to install.

There is none to find. In Claude Tag, GitHub access goes through the GitHub App path, and GitLab access follows a different route. Amara creates a GitLab user or service account just for Claude, adds it to the right groups or projects, and generates its personal access token. She then adds that token as a connector from the **Claude's connectors** tab, which requires the Owner role or the Claude Tag Admin permission.

The GitLab connector is API-only: over HTTPS, cloning a private project or pushing to any project fails. Cloning a repository into the session workspace requires connecting it through GitHub instead.